Reading a connected system in Claude for Financial Advisors begins with a look at the provider notes: `providers/` is listed ahead of the first call, and the folder matching the target system is read. Two components work this way. For searches of a connected research platform on topics passed along by a skill, the component is `research-read`. For the plugin's reads of a connected system, it is `source-extract`.